Linked organizations are the workload organizations beneath a Claude Enterprise tenant's parent organization. Those that are Claude Console organizations with Enterprise Frontier Safeguards (EFS) keep Anthropic's Compliance API on when the parent turns it off. During that time such an organization has a reduced set of working endpoints: the Activity Feed, the transparency log, Safety Cases and Safety Notices, and flagged messages, each usable only with a credential restricted to that organization. Activities that belong to the parent, such as member sign-ins and group changes, aren't recorded.